# Choosing among five ways to get a code review from Claude

Claude can review code through five routes. Three questions separate them: what starts the review, where it runs, and who may use it.

**Choose Code Review for reviews posted on GitHub pull requests across an organization.** Pull request activity starts it, depending on the repository's setting, and so does an `@claude review` comment. It runs on Anthropic infrastructure. The organization needs a Team or Enterprise plan and GitHub repositories, and an Owner or Claude Ship admin must turn the feature on.

**Choose the `/code-review` command to check your branch yourself.** You run it on your branch, and the review takes place in your Claude Code session. Anyone can use it, on any plan.

**Choose Ultrareview to launch a review from Claude Code that runs in the cloud.** You start it yourself, and it runs in a cloud sandbox. Signing in with a claude.ai account is required.

**Choose Claude in your own CI when the pipeline should be the trigger.** With GitHub Actions or GitLab CI/CD, pipeline events such as every pull request or merge request start the review, and your own CI runners do the work. This route is open on GitHub or GitLab to anyone with a Claude API key or cloud provider credentials.

**Choose your own reviewer when you want to write it yourself.** Build it as a Claude Code subagent or skill. Either you or Claude invokes it during a session, and it runs wherever you run Claude Code. Anyone who writes one can use it.

Two quick filters narrow the list. A repository on GitLab rules out Code Review, which covers GitHub-hosted repositories, and so does any plan other than Team or Enterprise.